Luis loves Torts and dreads Contracts, and left to himself he spends most evenings on the subject he already knows. Eight weeks before the bar, he wants a schedule that corrects the imbalance and still leaves room for his shifts at a restaurant.

At eight weeks out, the study-plan skill of the Law Student plugin in Anthropic's claude-for-legal repository would use normal mode, its setting for exams 4 or more weeks away. Normal mode weights subjects by weakness: weak subjects get about twice (~2x) the hours of strong ones. If Luis reports Contracts as weak and Torts as strong, Contracts receives roughly double the time, while Torts is still reviewed but not drilled heavily. The schedule is laid out day by day, stating which subject, which method and how long. The skill also says to leave slack for the student's actual life.